# Reference: IDs and Secrets in the Cloudflare Worker Sandbox Demo

Deploying the Cloudflare Worker variant of the self-hosted sandbox demos in anthropics/claude-quickstarts involves three configured values. Each has a different origin.

| Name | Where the value comes from | How it is set |
|---|---|---|
| `ANTHROPIC_ENVIRONMENT_ID` | The `env_...` ID in `claude-lock.json` | Written into `wrangler.toml` |
| `ANTHROPIC_ENVIRONMENT_KEY` | Minted in the Console: Environments, the environment, Keys | `npx wrangler secret put ANTHROPIC_ENVIRONMENT_KEY` |
| `ANTHROPIC_WEBHOOK_SECRET` | A placeholder at first, then the `whsec_...` secret from the Console | `npx wrangler secret put ANTHROPIC_WEBHOOK_SECRET` |

The lockfile lists resources by the file that declares them, so the environment ID is read like this:

```sh
jq -r '.resources["./environments/webhook-demo.yaml"].id' claude-lock.json
```

The agent's ID sits at `.resources["./agents/webhook-demo.md"].id` in the same file.

The webhook secret is set twice. After `npm install`, any placeholder is enough for `npx wrangler deploy`, which prints the Worker's `workers.dev` URL. That URL is then registered under Manage, Webhooks in the Console for `session.status_run_started`, in the environment's own workspace. The `whsec_...` value that the Console issues replaces the placeholder.

On the developer's machine, authentication means running `ant auth login` once or exporting `ANTHROPIC_API_KEY` in the shell. The other prerequisites are Node 20+, a Cloudflare account, `jq`, and version 2.0 or later of the `ant` CLI.

As for the environment key, it remains in the Worker and the Durable Object, which is the developer's code. The agent's bash is a stub and its filesystem is a `Map`, which leaves it unable to read the key. Where the README describes the key's location, it states that no org API key is involved.